**Lecture excerpt: separating planning from execution**

Consider a coding agent that runs for many turns. Most of those turns are mechanical, yet the outcome depends heavily on the plan. Computer use and multistep research pipelines have the same shape. Claude's advisor tool, a beta feature that needs the header `advisor-tool-2026-03-01`, is built for this kind of long-horizon work. A faster, lower-cost model, called the executor, carries out the task. In the middle of generation it can consult a higher-intelligence model, called the advisor, which returns a plan or a course correction.

In the Messages API, one consultation has four stages. First, the executor produces a `server_tool_use` block whose `name` is `"advisor"`. Second, Anthropic starts a separate inference pass on the advisor model, on its own servers. Third, the result goes back to the executor in an `advisor_tool_result` block. Fourth, the executor resumes generating with the advice in hand.

Students often ask where the executor's question is. There isn't one. The `input` of that `server_tool_use` block is empty. The executor decides when to call, just as it decides for any other tool, and the server supplies the context by giving the advisor the executor's transcript as quoted material.

Now the economics. Because the executor generates the bulk of the tokens, most generation happens at executor-model rates, while quality comes close to what the advisor model would deliver working alone. That advantage has a limit you should remember: as the executor's own capability approaches the advisor's, the benefit gets smaller.